`awsRegion:` and `workspaceId:` are the camelCase named arguments accepted by `Anthropic\Aws\Client`, the PHP client class for Claude Platform on AWS. That service gives Anthropic-operated access to the Claude Developer Platform through AWS infrastructure. The class is available after `composer require anthropic-ai/sdk aws/aws-sdk-php`. When `AWS_REGION` and `ANTHROPIC_AWS_WORKSPACE_ID` are set in the environment, the arguments can be dropped.

```php
$client = new Anthropic\Aws\Client(awsRegion: '...', workspaceId: '...');
```